**Our team will be putting responses into the EFS bucket. Could Anthropic's review role edit or remove them? What else does it reach?**

It can neither write, change, nor delete a response. In Enterprise Frontier Safeguards (EFS, beta) customer-owned storage on Amazon S3, the IAM role ending in `review` only reads and lists your team's responses under `review-responses/`.

Elsewhere, it writes, reads, and lists Safety Cases under `review-cases/`, and it writes summaries and Safety Notices under `review-summaries/` and `review-notices/`. Cases, summaries, and Safety Notices can all be permanently deleted through it. Reading a Transcript is not allowed. On the bucket's KMS key, the role has `kms:GenerateDataKey` and `kms:Decrypt`.